Marco is launching a live trivia game whose host is powered by Claude Haiku 4.5. He wants his calls served ahead of other traffic on game nights. His company has no capacity contract with Anthropic, so he searches for a Messages API setting that would move him up the line.

The feature he is picturing is Priority Tier, the service tier that the Claude API prioritizes over all other requests. A parameter alone cannot unlock it. Priority Tier on the Messages API needs a capacity commitment, and Anthropic has stopped selling those. Only organizations that already hold one can use the tier, until their contracts end. Setting `service_tier` to `"auto"` draws on Priority Tier capacity only if some is available.

Marco's requests run on the standard tier, the default, with best-effort availability. If he needs guaranteed capacity, he should contact Anthropic sales at https://claude.com/contact-sales.